**The code execution tool and Skills on the Claude API**

The code execution tool is required whenever a Claude API request uses Skills, the folders of instructions, scripts, and resources that Claude loads for specialized tasks. On the API, Skills run inside this tool's container, and that container lets a Skill's procedure do real work, such as running scripts in a terminal. In the Anthropic Python SDK, the tool is turned on through the `tools` argument of `client.messages.create`:

```python
tools=[{"type": "code_execution_20250825", "name": "code_execution"}]
```